The Anthropic account team handles requests for access to self-hosted Claude Managed Agents, the form of Managed Agents in which you operate the server. Contact the team to ask for access. Someone who belongs to a Claude Console organization that already has access can sign in at https://platform.claude.com and switch to that organization.